An internal tools developer at a hotel group maintains the dashboard that support staff use all day. Guests can already start a shared browsing session on the booking site, and he has to give staff a way to join from their side.

With the Zoom Cobrowse SDK, agents join through an iframe, a page embedded inside another page. The Zoom plugin's get-started guide, in Anthropic's knowledge-work-plugins repository, gives the markup in its fourth step, setting up the agent view:

```html
<iframe
  src="https://cobrowse.zoom.us/agent?pin={PIN}"
  allow="camera; microphone"
></iframe>
```

The `src` is `https://cobrowse.zoom.us/agent?pin={PIN}`, where `{PIN}` stands for the session PIN that the customer's page displays after starting the session. The iframe also carries the attribute `allow="camera; microphone"`. He can place this element in the dashboard and fill in the PIN for each session.